A matter folder, as defined by the `matter-workspace` skill in the regulatory-legal plugin of Anthropic's claude-for-legal repository, holds three files and one optional subfolder:

```
<slug>/
├── matter.md
├── history.md
├── notes.md
└── outputs/
```

`matter.md` records the client, counterparty, matter type, key facts and overrides. `history.md` is a dated log of events, decisions, drafts and reviews. `notes.md` holds free-form working notes. The optional `outputs/` subfolder collects skill outputs for that matter. The folder's name, the slug, is the matter's short name.